An incorrect value in `ANTHROPIC_AWS_WORKSPACE_ID` and an IAM principal that lacks a needed action are the two suspects for the same symptom on Claude Platform on AWS. In both situations a request did go out and arrive at the server, which sets them apart from an absent region or workspace ID, where the SDK client throws during construction. Debugging starts by comparing the configured `workspace_id` with the intended workspace and reviewing the principal's IAM actions. The symptom that calls for these checks is a 403.